**Q: With the sandbox on, one file in Claude Code's `/diff` pane just says `No diff content`. What's going on?**

That file is probably under a git filter driver that the diff mod switched off. In the bundled build, under conditions such as an active sandbox, the mod disables the filter drivers named in the repository's own config before reading the working tree. The file's hunks would then show its plain text against the form git stores, so the pane shows `No diff content`.

Under the same protection, a git command that may read the working tree does not run at all if the config cannot be read in full, has an `includeIf` other than `gitdir:` or `gitdir/i:`, names a git-lfs extension, or names a driver that cannot be switched off.